**Our Sonnet 4.6 desktop bot costs too much. Which end of the dial helps?**

*It runs at `max` effort today. Finance wants the bill cut, and my first idea is to disable thinking altogether.*

Leave `max`, but try `low` before disabling thinking. Internal benchmarking of the `computer_20251124` tool (a beta-header version of computer use) on Claude Sonnet 4.6 and Claude Opus 4.6 suggests that `max` adds token cost without improving accuracy on UI tasks, so avoid it on both models.

On those same two models, `effort` set to `low` uses fewer output tokens than turning thinking off completely. The model makes fewer mistakes, and so it needs fewer retries. That makes `low` a strong option for a cost-sensitive loop like yours, while `medium` is the suggested default for the best accuracy-to-cost ratio.